**Letting the Python SDK read the mounted token**

With a projected token mounted at `/var/run/secrets/anthropic.com/token`, an EKS application needs no code to open the file, post it for exchange or renew the result. The Anthropic Python SDK does those jobs once it knows the path, which the Pod spec exposes as `ANTHROPIC_IDENTITY_TOKEN_FILE`. The class that carries the path is `IdentityTokenFile`:

```python
import os
from anthropic import IdentityTokenFile

provider = IdentityTokenFile(os.environ["ANTHROPIC_IDENTITY_TOKEN_FILE"])
```

Give `provider` to `WorkloadIdentityCredentials` as `identity_token_provider`, and hand those Workload Identity Federation credentials to `anthropic.Anthropic(credentials=...)` to call the Claude API.